**Q: I assumed the promptable versus non-promptable requirements were where I'd begin for zero data retention on Claude too. Is it the same checklist?**

No, the starting points differ. The requirements for promptable and non-promptable offerings apply when you offer Enterprise Frontier Safeguards (EFS) to your own customers, known as end customers. For EFS, most requirements follow from whether an offering is promptable, including which end customers you can serve and how many user profiles you need. For zero data retention (ZDR), begin by checking which end customers are eligible instead. So a team planning EFS for its Claude-based offerings looks at how each offering is classified, while a team planning ZDR starts with the eligibility of its end customers.